Listing the names and sizes of a few hundred chat attachments is all a data analyst wants to do this afternoon, and he would rather not transfer every file just to fill in a spreadsheet. In the Claude Compliance API, the metadata endpoint fits that goal:

```
GET /v1/compliance/apps/chats/files/{claude_file_id}
```

This call retrieves metadata for a file referenced in chat messages and does not download the file's content. The response describes the file, with fields such as `filename` and `size_bytes`, but carries none of its bytes. If he later decides that he needs a particular file itself, he makes a separate request to the sibling endpoint, the same path with `/content` appended, which is the one that downloads the bytes.